# How to run a Message Batch on the Claude API

A Message Batch is a batch of Message creation requests sent to the Claude API together. The steps below use the endpoints listed in the Claude API beta reference.

**1. Create the batch.** Send the Message creation requests to `POST /v1/messages/batches`.

**2. Poll until it completes.** Call the retrieve endpoint with the batch's ID:

```
GET /v1/messages/batches/{message_batch_id}
```

This endpoint is idempotent and can be used to poll for completion. Its response has a `results_url` field, and a request to that URL is how you access the results.

**3. Read the output.** The results endpoint streams a `.jsonl` file:

```
GET /v1/messages/batches/{message_batch_id}/results
```

**4. Cancel if plans change.** At any time before processing ends, you may call `POST /v1/messages/batches/{message_batch_id}/cancel`. Once cancellation is initiated, the batch enters a `canceling` state. While it is in that state, the system may complete requests that are in progress and non-interruptible, and it finalizes the cancellation afterward.

**5. Find earlier batches.** `GET /v1/messages/batches` lists all Message Batches within a Workspace. The most recently created batches are returned first, so new work appears at the top of the list.

**6. Remove a batch.** Deleting is a separate operation from canceling and has its own HTTP method: `DELETE /v1/messages/batches/{message_batch_id}`.